To cap a Claude Managed Agents (beta) session at $250.00, multiply the dollars by 100 and write `"25000"`. A $5 cap is written `"500"` by the same arithmetic. Reading `"25000"` as $25,000 overstates the cap a hundredfold, since session budgets are counted in cents. The value belongs in the budget's `max_list_cost.amount`, which is set when the session is created:

```json
"amount": "500"
```